**Where does the request ID show up on a failed Claude API request?**

In two places. The `request-id` response header carried it already, and on August 19, 2025, Anthropic started including the request ID directly in error response bodies as well. The body copy was added alongside the header, so the header was not removed and code that reads `request-id` did not have to change.

In practice you can choose whichever location suits your error handler. If it already parses the body of an error response, the ID for the failed request is right there. If it inspects headers, `request-id` is the one to read. The August 2025 change concerned error response bodies in particular.